**Q: I went looking for a way to make the Claude Code iMessage plugin react to a message or reply in a thread and found nothing. I'm guessing that's a limit of how it sends, not a setting I missed?**

You guessed right. The plugin sends through AppleScript, which can send messages but cannot tapback, edit or thread-reply. Those actions require private API. The plugin's delivery configuration is limited accordingly, and this channel has no `ackReaction` or `replyToMode` setting. The delivery options that it does offer are `textChunkLimit` and `chunkMode`, which control how text is split.